**Q: I'm a founder with no law degree, and I'm a bit worried about picking "non-lawyer" when I set up the employment-legal plugin. Won't that lock me out of half the features?**

It won't. The cold-start-interview skill in Anthropic's claude-for-legal employment-legal plugin has Claude tell non-lawyers that every feature is open to them: research, review, drafting and tracking.

Two things do change. Outputs are framed as research for attorney review rather than as verdicts, so in place of "GREEN — sign it" you get "here's what I found and here are the questions to ask before you sign." Claude is also instructed to pause before steps that have legal consequences. The skill says to give this explanation once and not to repeat it on every output.